**Credential helper in Claude Desktop on third-party (3P): is the output fetched once at launch and reused until the user quits?**

No, it has a lifetime. Claude Desktop on 3P holds the output of a credential helper in memory for the number of seconds set in `inferenceCredentialHelperTtlSec`. After that time it discards the value and re-fetches it, so the key controls how long one result stays in use.

The read-at-launch behavior you have in mind belongs to a different delivery method. Credentials placed directly in managed configuration, such as `inferenceGatewayApiKey` or `inferenceBedrockBearerToken`, are read from the OS preference store or registry at launch and held in memory.